Ines runs a book club on Zoom with an app that seats everyone in a shared scene. A member who isn't hosting tries to start the scene and can't. Ines wants to know who may start it and how the rest of the group gets in.

The Zoom Apps SDK Layers API sets three constraints here. Only a meeting host can set the rendering context to immersive, the shared canvas view used by Team and Presentation modes. Only one immersive context can exist at a time, and a second attempt fails with an error. Finally, the host must use `sendAppInvitationToAllParticipants` to transition the other participants.

As host, Ines starts the scene through the app's call to `runRenderingContext` with `view: 'immersive'`, and the app then sends the invitation. It lists `sendAppInvitationToAllParticipants` among its capabilities in `zoomSdk.config`.